Rafael manages releases for an online store. His team wants an agent that repairs failing checks on GitHub, and he has one concern: two engineers sign off on every change today, and he wants that habit to survive once software is pushing commits.

PR Steward, a Claude agent in public beta on Team and Enterprise plans, is designed not to approve or merge pull requests. Its work is pushing commits for review feedback, attempting to fix failing checks and merge conflicts, and replying to comments.

The sign-off rule itself belongs in branch protection. Rafael should use branch protection on the repository to require the approvals he wants before anything merges. In his case that means requiring two approvals. PR Steward then works on the pull request's problems, and branch protection is what holds the merge until the required approvals are in.